**Even my "still running" results get a 404 on a message thread. Which cases cause that with async tools in the Claude Messages API?**

Two situations affect both running results (sent while a call is in progress) and late results (sent afterward for such a call). On a thread, expect the 404 error with the code `thread_not_found` when:

* The result is for a tool that a `tool_addition` block defined. That block belongs to mid-conversation tool changes, which are in beta.
* The result comes after a response with an unfinished server tool call, an unfinished MCP connector call, or an unfinished run of Claude's code.

Recover by replaying the conversation from your own copy in a new create request that includes the result.